`CLAUDE_CODE_SKIP_PROMPT_HISTORY`, the variable that stops Claude Code from writing a transcript or prompt history, isn't always set on purpose. It can reach a session through a shell profile, a wrapper script, or a parent process that exported it. If you didn't intend it, remove the variable from the shell or script that launches `claude`, then start a new session. Messages from the current session aren't saved retroactively.